Dev, a junior engineer at a fitness startup, has been handed the task of adding Zoom classes to the Android app. He opens a folder full of concept notes, examples and references and cannot tell what to read first.

The zoom-meeting-sdk-android skill in the partner-built Zoom plugin (anthropics/knowledge-work-plugins) numbers its supporting files under "Start Here":

1. `android.md`
2. `concepts/lifecycle-workflow.md`
3. `concepts/architecture.md`
4. `examples/join-start-pattern.md`
5. `scenarios/high-level-scenarios.md`
6. `references/android-reference-map.md`
7. `references/environment-variables.md`
8. `references/versioning-and-compatibility.md`
9. `troubleshooting/common-issues.md`

Dev begins with `android.md`, then reads the two concept files on lifecycle workflow and architecture. The join/start pattern example follows, then the high-level scenarios. Three references come next, covering the Android reference map, environment variables, and versioning and compatibility. Common troubleshooting issues close the sequence.